During code review for a restaurant menu-costing tool, a junior engineer flags an odd dated string and asks whether it is leftover debug text that can be deleted. The line, written with the Claude Python SDK, lists the files that an agent session produced:

```python
files = client.beta.files.list(scope_id=session.id, betas=["managed-agents-2026-04-01"])
```

The string should stay, because it is a beta header. On Claude Platform, beta headers give access to experimental features and new model capabilities before they become part of the standard API. This one, `managed-agents-2026-04-01`, belongs to Claude Managed Agents. The tool depends on it for outcomes, the beta feature that lets the agent revise a costing sheet until a grader confirms it meets a rubric. It is also required for this particular call, since filtering the file list by `scope_id`, the session's ID, needs that header on the request.